A shopper chatting with a grocery assistant types a question just as two slow price comparisons finish. The developer has to pack both outputs and the question into one message and is considering sorting everything by arrival time.

With async tools on the Claude Messages API, these outputs are late results: `tool_result` blocks for calls first answered with `status: "running"`. As in every `user` message, `tool_result` blocks come before any text. Among themselves they can be in any order, so no sorting is needed:

```json
[
  { "type": "tool_result", "tool_use_id": "toolu_03", "content": "Job 8 has finished. Store B is cheaper." },
  { "type": "tool_result", "tool_use_id": "toolu_01", "content": "Job 7 has finished. Store A is cheaper." },
  { "type": "text", "text": "Do they deliver on Sundays?" }
]
```

The shopper's text goes last in these blocks, even if it arrived first.